# Keeping Workflow State on Disk in Claude Code Slash Commands

A slash command in Claude Code is a Markdown file with optional YAML frontmatter. When a workflow spans several commands, its progress has to be recorded somewhere. The advanced-workflows reference of the command-development skill, part of the plugin-dev plugin in Anthropic's claude-plugins-official repository, recommends storing that state in a plugin-specific `.local.md` file such as `.claude/plugin-name-workflow.local.md`.

The template file has two layers. Its frontmatter holds named fields:

```markdown
---
workflow: deployment
stage: testing
started: 2025-01-15T10:30:00Z
environment: staging
branch: feature/new-api
commit: abc123def
tests_passed: false
build_complete: false
---
```

Below the frontmatter, a Markdown body names the current stage and lists the completed steps and the pending ones. In the template, validation and the branch check are done, testing is in progress, and build, deploy and smoke tests are pending.

A command that continues the workflow declares `allowed-tools: Read, Write`. It brings the state file in with an `@` file reference and parses the YAML frontmatter to work out the next step:

```markdown
---
description: Continue deployment workflow
allowed-tools: Read, Write
---

Current stage: @.claude/plugin-name-workflow.local.md

[Parse YAML frontmatter to determine next step]
```

The same file supports the Workflow Recovery pattern, which deals with interrupted workflows. The resume command declares only `allowed-tools: Read`. After loading the state file, it displays when the workflow started, which environment it targeted and which step was last completed. The user then picks one of three numbered options: resume from the last step, restart from the beginning, or abort and clean up.